`client.beta.agents.create(...)` in the Python SDK accepts different permission policies within one Claude Managed Agents (beta) agent. Here both `agent_toolset_20260401` and the `github` MCP toolset default to `auto`, where the server evaluates each call, while a `configs` override makes `bash` always wait for approval:

```python
agent = client.beta.agents.create(
    name="Ops Agent",
    model="claude-opus-5-6",
    mcp_servers=[
        {"type": "url", "name": "github", "url": "https://mcp.example.com/github"},
    ],
    tools=[
        {
            "type": "agent_toolset_20260401",
            "default_config": {"permission_policy": {"type": "auto"}},
            "configs": [
                {"name": "bash", "permission_policy": {"type": "always_ask"}},
            ],
        },
        {
            "type": "mcp_toolset",
            "mcp_server_name": "github",
            "default_config": {"permission_policy": {"type": "auto"}},
        },
    ],
)
```